**Memory stores and sharing between sessions**

A memory store in Claude Managed Agents (beta) is shared by all sessions that attach it. Filesystem state behaves differently: in a cloud environment, sessions do not share it, and each session has its own isolated Linux container. Two cloud sessions attached to the same memory store therefore have that store in common while their container filesystems stay separate.